A travel itinerary app streams Claude's suggestions through a hand-written HTTP client. On busy days, some itineraries stop halfway, yet the team's alert for HTTP 529 responses stays quiet.

Their monitoring misses a second place where failures appear. The Claude API might occasionally send errors inside a Messages event stream, as a server-sent event named `error`. During periods of high usage, for example, the stream might contain this:

```sse
event: error
data: {"type": "error", "error": {"type": "overloaded_error", "message": "Overloaded"}}
```

An `overloaded_error` would normally correspond to HTTP 529 in a non-streaming request. In a streamed response it can arrive as an event among the others. The team's client should check for `event: error` while reading, take the kind of failure from `error.type` in the data, and count `overloaded_error` alongside the 529s it already tracks.